**Only expected one workflow run, got a second**

*After `workflow_run.status_ended` my Claude Managed Agents (beta) stream showed a new `workflow_run.created`, and I hadn't sent anything. Is that a duplicate?*

It's a new run, and it's normal. Once a dynamic workflow run ends, the agent takes a turn on the run's ending notice, a message the server sends it about the finished run. During that turn the agent is free to start another run, so your client has to check again for open runs before it calls the work done.

You won't find the notice in the stream, because it isn't an event. The events of the agent's turn do appear. If the run ended because the session was archived or terminated, there is no notice and no turn.